When a Windows app built on the Zoom Video SDK both runs AI processing on video and shows it on screen, the two uses need not share a resolution. The partner-built Zoom plugin in anthropics/knowledge-work-plugins recommends, for performance, sending lower-resolution 360p raw frames to the AI delegate while the display gets 720p. The raw data pipe handles the first with `pipe->subscribe(ZoomVideoSDKResolution_360P, aiDelegate)`, and the Canvas API handles the second with `user->GetVideoCanvas()->subscribeWithView(hwnd, aspect, ZoomVideoSDKResolution_720P)`.